# How to Delete a Skill Version with curl on the Claude API

These steps call the Claude API's beta Delete Skill Version endpoint directly at `api.anthropic.com`.

**1. Collect two values.** The URL needs the skill's unique identifier, which fills the `skill_id` path parameter, and the identifier of the version to remove, which fills the `version` path parameter. Each is a string. Put them in the shell variables `SKILL_ID` and `VERSION`. For the request below, which sends no beta header, `VERSION` is the version ID.

**2. Make your API key available.** Set `ANTHROPIC_API_KEY`; the request sends it as a bearer token in the `Authorization` header.

**3. Send the request.** The route is `/v1/skills/{skill_id}/versions/{version}` and the method is `DELETE`, which curl sets with `-X DELETE`:

```bash
curl https://api.anthropic.com/v1/skills/$SKILL_ID/versions/$VERSION \
    -X DELETE \
    -H 'anthropic-version: 2026-10-21' \
    -H "Authorization: Bearer $ANTHROPIC_API_KEY"
```

**4. Decide on optional headers.** Three optional headers are accepted by this endpoint: `anthropic-version`, a string; `anthropic-beta`, an array of AnthropicBeta values; and `anthropic-workspace-id`, a string. The command above uses only the first, with the value `2026-10-21`. Take care if you add the `skills-2025-10-02` beta header, because `VERSION` must then be the version's Unix epoch timestamp and not its version ID.